Chiara helps maintain a PHP library and has a practical question after a fix goes in: will users be able to install the new version without anyone doing more work, or does someone have to push it out by hand?

For the Anthropic SDK for PHP, kept in the GitHub repository anthropics/anthropic-sdk-php, the answer depends on how the change was made. CONTRIBUTING.md says that changes made through the automated release PR (pull request) pipeline should publish automatically to Packagist, where the SDK is listed as `anthropic-ai/sdk`.

The guide also covers the other case: "If the changes aren't made through the automated pipeline, you may want to make releases manually." Chiara therefore checks which route the fix took. If it went through the release PR pipeline, publishing should happen by itself. If it didn't, a manual release may be needed.